**Lecture notes: effort first, model change second**

*The order of escalation.* Most workloads on the Claude API should begin on the latest Claude Opus model. When results disappoint, the next experiment is the same evals on a Claude Opus model at higher effort. Claude Fable 5.2 becomes the right move when those evals still miss your requirements.

*What you move to.* Claude Fable 5.2 has the model ID `claude-fable-5-2`, and every customer on the Claude API can use it. Its intended territory is demanding reasoning and long-horizon agentic work.

*The controls after the move.* Adaptive thinking is always on for Claude Fable 5.2, as it is for Claude Mythos 5.2. The effort parameter governs how deeply either model thinks. Token counts for both come from the tokenizer introduced with Claude Opus 4.7.

*Where in a conversation to move.* Some teams escalate mid-conversation, handing only the hardest step to Claude Fable 5.2. Reasoning lives in thinking blocks that are resent with the history, and with Claude Opus 5.6 their fate depends on direction:

- A handoff from Claude Opus 5.6 to Claude Fable 5.2 or Claude Mythos 5.2 drops the reasoning.
- A handoff from Claude Fable 5.2 or Claude Mythos 5.2 to Claude Opus 5.6 keeps it.

*Example.* A migration agent that plans on Claude Fable 5.2 and then executes steps on Claude Opus 5.6 carries the planning reasoning forward. The reverse arrangement, with Claude Opus 5.6 working first and Claude Fable 5.2 taking over, starts the second phase without the reasoning from the first.